A junior analyst at a brokerage has drafted a paragraph saying a medical device maker "has several ways to grow," and her senior wants to know how big each one is and when it arrives. The initiating-coverage skill, in the equity-research vertical plugin of Anthropic's anthropics/financial-services GitHub repository, sets a standard for this part of a first-coverage report. Its reference for Task 5 (Report Assembly) calls for a Growth Drivers section of 800-1,200 words inside the Financial Analysis pages, 18-30. The section covers 3-5 key growth drivers. Each one is quantified with a specific opportunity size, given a timeline and milestones, and backed by supporting data from the financial model built in Task 2. Under that standard, her paragraph becomes three to five sized and dated drivers tied to model figures.